Enterprise Admin Console management of Claude for M365 affects attachments, features, and traces for members, who sign in with a Claude account. Files that these members attach are not uploaded to Anthropic. Dictation and icon search are not available to them. The add-in also does not send their diagnostic traces to `api.anthropic.com`, although it can send traces there for other users with a Claude account sign-in.